**What do I get if I leave the `server`, `store`, and `logging` settings of a self-hosted Claude Managed Agents server untouched?**

You get the built-in defaults. Written out in the YAML settings file, the four main ones look like this:

```yaml
server:
  addr: 127.0.0.1:8400
store:
  backend: memory
logging:
  format: text
  level: info
```

So the server accepts connections on `127.0.0.1:8400` and writes logs in `text` format, with `info` as the lowest level recorded. Pay attention to `store.backend`: `memory` holds the server's data only until the next restart, which erases it. The other value is `postgres`. To confirm what is in effect, read the startup log, which lists the settings that you set and most defaults, each with the origin of its value.